Priya maintains a payments service with Claude Code, and for six months she has written down a new instruction every time something went wrong. Her notes for Claude now run to several screens, and Claude has started skipping rules that it used to respect.

The file she keeps extending is CLAUDE.md, the instruction file that Claude Code loads at launch, and the symptom comes from how that file works. It is not a bug in Claude. CLAUDE.md is guidance, not enforced configuration. Each line competes with all the others for Claude's attention, so adding lines makes any single rule less reliable.

Priya's fix is to cut rather than add. She stops trying to record everything and trims the file until it is tight, because Claude follows more of a lean CLAUDE.md than a long one.